One leftover setting is enough to keep an older self-hosted Claude Managed Agents server from starting. Versions up to and including 0.17 lack workload authorization grants, a beta capability that gets each agent its own OAuth access token for MCP servers behind an authorization server. If you return to one of those versions with the grants configuration still present, startup fails. The setting responsible is `agent_identity.wag`, and it must be unset for a 0.17 or earlier release to run.